**Commit history of a tag cost script (Python SDK)**

These commits trace a script at an eligible Claude Enterprise organization. It calls the Usage and Cost Analytics API for a beta report with chat and session tags, which label chats, Claude Code sessions, and Cowork sessions outside claude.ai projects.

**Commit 1: fetch December 2026 by tag value.** The script runs with `ANTHROPIC_API_KEY` set to an Analytics API key. The team's tag key is `cost_code`. Another team would swap in its own key and keep `claude_apps`.

```python
import anthropic

client = anthropic.Anthropic()

rows = client.beta.organization.analytics.cost.list(
    starting_at="2026-12-01T00:00:00Z",
    ending_at="2027-01-01T00:00:00Z",
    group_by=["tags.claude_apps[cost_code]"],
    limit=1000,
)
```

**Commit 2: read the nested value.** A row's `group` looks like `{ "tags": { "claude_apps": { "cost_code": "CC-4410" } } }`, so the loop descends through `tags` and `claude_apps` to reach the tag key.

```python
for row in rows:
    tags = row.group.tags or {}
    cost_code = tags.get("claude_apps", {}).get("cost_code")
    print(f"{cost_code}: {row.cost.amount}")
```

**Commit 3: label the unit.** A reader took the printed figures for dollars. Amounts are in cents, so the output now says so.

```python
    print(f"{cost_code}: {row.cost.amount} cents")
```

**Commit 4: show the project share.** Finance asked how much of each cost code comes from projects. After a check of the limits on grouping by `tags.claude_apps`, the request gained a second dimension.

```python
    group_by=["tags.claude_apps[cost_code]", "claude_project_id"],
```

For any one cost code, the project share is the sum of its rows that have a project ID.